Before touching any settings, the operations lead at a furniture-catalog copywriting service wants a list of which changes will permanently start the log of Anthropic staff access in a workspace. She has a storage bucket and an encryption key of her own to hook up.

That log is Access Transparency, a Compliance API record of access to your data by Anthropic personnel. In the organization carrying Enterprise Frontier Safeguards (EFS) customers' traffic, any of these turns it on for a new or existing workspace:

- turning on EFS
- turning off Anthropic Human Review
- attaching a bucket
- attaching a customer-managed key

Merely registering a bucket leaves it off, so she can register hers without triggering it. Anthropic can refuse to attach a bucket or a customer-managed key while Human Review is on. These rules cover Claude Platform, Claude Platform on AWS, and Claude Models on Google Cloud (Anthropic managed).